**Q: Won't moving from `high` to `xhigh` inflate our token usage? We only want Claude Sonnet 5.5 to stop writing its working before the JSON we ask for in the prompt.**

In this particular case, total output tokens stay about the same. When JSON is requested in the prompt, without structured outputs, for a task that needs a few steps of working out, Claude Sonnet 5.5 often does that working in the response text. At `xhigh` effort with adaptive thinking, it does the working in its thinking and nearly always returns only the JSON. The tokens move from the visible text into the thinking.

"Nearly always" isn't a guarantee, so keep a parser that takes the last JSON value. With structured outputs the comparison differs: there, `xhigh` uses more output tokens than `high`.